Two needs can arise while building a presentation with Claude: bringing in context that lives outside the deck, and applying the same task recipe repeatedly. The first is met by connectors and the second by Skills. Both are supported in Claude for PowerPoint, the add-in that brings Claude into PowerPoint and is generally available to Pro, Max, Team, and Enterprise plans.